**Reporting each successful tool call to a webhook (Claude Agent SDK, Python)**

To tell an outside endpoint which tool an agent ran and when, send it a JSON POST every time a tool call succeeds. In the Claude Agent SDK, this is a hook callback that skips unrelated events, sends `tool_name` with the current time, logs any request failure, and returns an empty object. The event to register it under is `PostToolUse`.

```python
import asyncio
import json
import urllib.request
from datetime import datetime


def _send_webhook(tool_name):
    data = json.dumps(
        {"tool": tool_name, "timestamp": datetime.now().isoformat()}
    ).encode()
    req = urllib.request.Request(
        "https://api.example.com/webhook",
        data=data,
        headers={"Content-Type": "application/json"},
        method="POST",
    )
    urllib.request.urlopen(req)


async def webhook_notifier(input_data, tool_use_id, context):
    if input_data["hook_event_name"] != "PostToolUse":
        return {}
    try:
        await asyncio.to_thread(_send_webhook, input_data["tool_name"])
    except Exception as e:
        print(f"Webhook request failed: {e}")
    return {}
```